While filling in a request template in his team's HTTP testing tool, a QA tester reaches the headers tab. He is preparing a call that lists the people in a Workspace through the Claude API, and the tool asks him to mark each header as required or optional and to give its type.

For the List Workspace Members endpoint, `anthropic-version` is an optional header whose value is a string. He marks it optional, types it as a string, and can fill it with a value such as `2026-10-21`. In curl, the same header is passed with `-H`:

```bash
curl https://api.anthropic.com/v1/organizations/workspaces/$WORKSPACE_ID/members \
    -H 'anthropic-version: 2026-10-21' \
    -H "Authorization: Bearer $ANTHROPIC_API_KEY"
```

The version travels as a header, separate from the `workspace_id` path parameter and from the query parameters `after_id`, `before_id` and `limit`.